**Three tools for drafting replies from a help center**

Drafting a support reply takes little: a way to read and save the draft, and access to the help center. On Claude Managed Agents (beta), that means `read`, `write` and `web_fetch`, with everything else disabled. `allowed_domains` holds `web_fetch` to `help.example.com`. At worst, a ticket steers these tools into altering sandbox files or opening help pages, so `write` and `web_fetch` run on `auto` (the server evaluates each call) and not `always_ask` (each call waits for approval). Tools switched on later with no policy inherit `always_ask` from `default_config`. In Python:

```python
toolset = {
    "type": "agent_toolset_20260401",
    "default_config": {"enabled": False,
                       "permission_policy": {"type": "always_ask"}},
    "configs": [
        {"name": "read", "enabled": True,
         "permission_policy": {"type": "always_allow"}},
        {"name": "write", "enabled": True,
         "permission_policy": {"type": "auto"}},
        {"name": "web_fetch", "enabled": True,
         "allowed_domains": ["help.example.com"],
         "permission_policy": {"type": "auto"}},
    ],
}
```